Anya, who runs a chess-coaching site, has been guessing at argument names for `anthropic_federation_rule` by copying snippets from old pull requests. She also wonders whether a resource type exists for something that she has never seen covered in the Claude Platform docs.

Both answers are on the Terraform Registry, under the Anthropic Terraform provider's entry `anthropics/anthropic`:

```text
https://registry.terraform.io/providers/anthropics/anthropic/latest/docs
```

Each resource has a reference page there that gives its arguments and its attributes, so she can look up `anthropic_federation_rule` and stop guessing. The Registry also lists every resource type that the provider has, which is more than the Claude Platform docs cover. A type missing from those docs may therefore still exist, and the Registry list is the place to confirm it before she writes a workaround script.